**Test plan: a Ruby gateway that forwards Claude tool-use turns**

The gateway stores assistant turns from the Claude API and resends them with later requests through the Anthropic Ruby SDK. These tests guard the round trip.

**Test 1: thinking blocks survive storage.** Save an assistant turn from a tool-use exchange, load it, and assert that each `thinking` and `redacted_thinking` block is exactly as received.

**Test 2: empty blocks survive.** Repeat with a block whose `thinking` field is empty. It must still be passed back.

**Test 3: the type filter keeps both kinds.** The gateway filters content blocks by type before resending, so its allowed list must name `thinking` and `redacted_thinking`.

**Test 4: the failure is recognized.** Thinking blocks that don't match what the API returned can draw a 400 `invalid_request_error`. Simulate one and check that the log keeps the start of the message, which gives the block's position (for example, `messages.1.content.0`), and the sentence "`thinking` or `redacted_thinking` blocks in the latest assistant message cannot be modified. These blocks must remain as they were in the original response."

**Test 5: the request ID is logged.** Every response has a unique `request-id` header, such as `req_018EeWyXxfu5pfWkrYcMdjWG`, repeated as `request_id` in error bodies. Support can resolve an issue faster when given it. In Ruby, the SDK error exposes it:

```ruby
begin
  forward_turn # the gateway's own method that calls the API
rescue Anthropic::Errors::APIStatusError => e
  puts e.request_id
end
```

Ports to other SDKs read `request_id` (Python), `requestID` (TypeScript), `RequestID` (C#, Go), `requestId()` (Java), `getRequestID()` (PHP) or `request_id()` (Rust).